An import for a Claude API error-code class may not resolve when its path was copied from another code's class. Classes for different codes don't have to share a namespace in the latest SDKs. The fix is to take the class name, which follows the error code's name, and search for it in the SDK's source code. In Java, for instance, the code `enforced_spend_limit_reached` has the class `EnforcedSpendLimitReachedException`, found in `com.anthropic.models`.